Confirmation of an ad account change in the Toffu plugin for Claude takes the form of a single call. First a `propose_*` tool stores the change and produces a preview, and the client shows that preview to the user. The client then makes the apply call, which counts as the confirmation and executes exactly one stored proposal. Anything the server has not been asked to apply stays unexecuted. The two tools that make this call are `apply_change` and `apply_write`.